Ten years is the cycle for both Madrid International and EUIPO trademarks. For an EUIPO mark, a 6-month grace period is available on payment of a surcharge. For a Madrid mark, renewal happens at WIPO, but a designated country may add its own use or declaration requirement, US §71 being one example. That is how the portfolio skill of the ip-legal (IP Counsel) plugin in Anthropic's claude-for-legal repository describes these systems, with computed deadlines offered as reference only.